**Q: I've retried several times and Claude Tag still says "I couldn't find a Claude Code environment for your account" in my DM. Is this mine to fix or my admin's?**

In a DM, it's yours to check first. One-to-one DMs in Slack run on your own claude.ai account, and when this error persists after retries, the environment your account is set to use may no longer be available. Go to `claude.ai/code` and check it there.

Channels are a different case. If a Slack channel, not a DM, shows session-start failures that mention an environment, send that to your Claude admin, meaning whoever manages your organization's Claude account at claude.ai.